A school district administrator, Ruben, wants enrollment figures on one screen and does not know how many numbers, charts and tables should share it, or where each belongs. The `/build-dashboard` skill in Anthropic's Data Analyst plugin (`data`, in the anthropics/knowledge-work-plugins repository) follows a standard layout and adapts it to the content. Across the top sit 2-4 KPI cards, small boxes for headline numbers such as total enrollment. The middle holds 1-3 charts for trends and breakdowns, and the primary chart gets the largest area. At the bottom an optional detail table, sortable and scrollable, gives drill-down data such as a row per school. Filters go in the header or in a sidebar, depending on how complex they are. Ruben can expect his totals first, his trends next and the school-level rows last.